**Where the embedding key goes in the Claude Cookbook RAG guide**

To produce embeddings for its in-memory vector database, the Claude Cookbook guide "Retrieval augmented generation" (published July 2, 2024) relies on Voyage AI through the Python `voyageai` library. The Voyage client needs its own credential, and the guide stores it in an environment variable called `VOYAGE_API_KEY`. When the guide's `VectorDB` class is created without an explicit key, it reads that variable:

```python
if api_key is None:
    api_key = os.getenv("VOYAGE_API_KEY")
self.client = voyageai.Client(api_key=api_key)
```

Setting `VOYAGE_API_KEY` before constructing the database therefore removes the need to pass the key by hand.